**Container memory limits and host memory in self-hosted Claude Code**

Processes anywhere on a machine can be killed by the kernel once the host as a whole exhausts its memory, so the limits of all runner containers added together have to stay under what the host has. Within that total, each Claude Code self-hosted runner (public beta, Team and Enterprise plans) gets a container to itself, runs at `--capacity 1`, and is capped at a single session's memory. The setting's name depends on the platform: Kubernetes uses `limits.memory`, Docker uses `--memory`, and a Compose file uses `mem_limit`.